# Giving teammates the same Claude Code configuration

A team that wants every developer's Claude Code to start with the same project rules, commands, and external tool connections can rely on version control. Once CLAUDE.md, the commands, and the MCP config are in the repo, a fresh clone picks them up automatically. In practice this means checking in `.claude/`. For skills, the reusable prompts invoked as slash commands, there is also the option of packaging them as a plugin, which teams then install through the `/plugin` command.